**When the last cacheable block is not the one to cache**

Some Claude API requests call for a cache marker on a particular block, for instance the long system text, while the top-level `cache_control` parameter always targets the last cacheable block. For that finer control, leave out the top-level parameter and add `"cache_control": {"type": "ephemeral"}` to the chosen content blocks. The approach is called manual cache control, one of the two ways to use prompt caching. This Python SDK call marks the system block:

```python
response = client.messages.create(
    model="claude-opus-5-6",
    max_tokens=16000,
    system=[{
        "type": "text",
        "text": "You are an expert on this large document...",
        "cache_control": {"type": "ephemeral"}
    }],
    messages=[{"role": "user", "content": "What changed in chapter two?"}]
)
```